A small brewery prints its keg labels from an aging desktop program that has buttons and menus but no way to script it. Someone spends an hour each batch day typing beer names and dates into the same dialog boxes.

Claude's computer use tool on the Claude API handles work that exists only behind a visual interface: GUIs, web apps and the like. Claude takes screenshots to see the screen, then issues mouse and keyboard commands to click fields and type values.

There are two options for where this happens. In a self-hosted setup, the developer runs the environment; alternatively, the environment can be Anthropic-hosted. That is why computer use counts as either client-side or server-side. Since the label program lives on the brewery's own machine, its developer picks the self-hosted option.